Async tool calls on the Claude Messages API have no mandatory ending. Such a call is a slow custom tool call answered first with `status: "running"`, and the API never demands the final result that would normally follow. An application can stop work in the middle of it, for instance when the user cancels or the process shuts down. The freedom has a cost if the conversation is sent again: Claude might wait for the missing result. When the real outcome can no longer be delivered, the application itself has to end the call with a `failed` result.